Some jobs involve documents stored on a computer, information held in a connected tool, and pages open in a web browser. A person who wants to pass such a job to Claude in full can use Claude Cowork. In that product, Claude takes on the complete task and operates directly on the person's local files, their connected tools and their browser.